**We moved a batch of people to unified Claude. Can I rely on the Top connectors and Top skills cards to show what they're using?**

Not fully, for now. Unified Claude combines chat and Claude Cowork, and once a Claude Enterprise member has it, most of their chat and Cowork usage is reported on a separate line named "Chat and Cowork unified". The Top connectors and Top skills cards in Claude Enterprise analytics don't include that line yet. For the members you have moved, the usage reported on the unified line is therefore missing from both cards. This is a reporting gap only, because the way usage is counted or billed does not change.